**Three things for my Claude Code inventory: per-group config, usage metrics, data retention. Does the API expose them?**

Yes, as booleans in the Compliance API's effective organization settings, from GET `/v1/compliance/organizations/{organization_id}/settings`.

`claude_code_managed_settings_group_based` is true when groups of members have their own Claude Code managed settings in place of a single configuration for the organization. `claude_code_metrics_logging_enabled`, labeled "Claude Code analytics" for admins, reports whether Claude Code sends usage metrics for the organization's analytics. `claude_enterprise_claude_code_zero_data_retention_enabled` reports whether zero data retention applies to Claude Code.

That last setting is reported for Claude Enterprise organizations. It describes the arrangement at the organization level, so a retention setting on an individual workspace is not reflected in it.